**Stage 2 of the doc-coauthoring skill: purpose and shape**

Anthropic's anthropics/skills repository on GitHub holds skills, which are folders of instructions, scripts and resources that Claude loads dynamically for specialized tasks. One of them, doc-coauthoring, guides a user through writing a proposal, technical spec, decision doc or similar document in three stages: Context Gathering, Refinement & Structure, and Reader Testing.

The middle stage, "Refinement & Structure", is where the text gets written. Its stated goal is to build the document section by section through brainstorming, curation and iterative refinement. Every section passes through the same six steps: Clarifying Questions, Brainstorming, Curation, Gap Check, Drafting and Iterative Refinement.

Before that cycle begins, the user and Claude need an agreed structure. Some users arrive without knowing which sections their document needs. For them, the skill tells Claude to suggest 3-5 sections that suit the type of document and its template, and then to ask whether the structure works or should be adjusted.

Order of work is a separate matter. When the structure is clear, Claude is told to ask where the user would like to begin and to suggest whichever section has the most unknowns. In a decision doc that is usually the core proposal, and in a spec it is typically the technical approach. The skill says that summary sections are best left for last.